Six agents divide up the work in one Claude plugin for general partner teams in private capital. Plan comparison falls to `chronograph-budget-vs-actuals-variance`, fund reviews to `chronograph-fund-quarterly-review-pack`, valuation changes to `chronograph-markup-markdown-brief`, company reports to `chronograph-portfolio-company-one-pager` and per-company value attribution to `chronograph-tvpi-attribution-by-company`. End-to-end orchestration belongs to `chronograph-gp-analyst`. The plugin that includes all six is Chronograph GP.